**Q: Our disputes would probably land outside the Second and Ninth Circuits. How does the claude-for-legal clearance skill decide which US confusion test to run?**

For other circuits, Anthropic's `/ip-legal:clearance` skill has Claude walk through that circuit's own named multi-factor test. Its examples are *Frisch's Restaurants* in the Sixth Circuit, *Scotch Whisky Association* in the Seventh and *Lapp* in the Third.

The choice of test rests on forum. Claude picks based on where you plan to enforce, taken from your practice profile, which the plugin's cold-start interview writes. It picks the TTAB if the immediate forum is registration, and the skill pairs the TTAB with the *du Pont* test. Otherwise it goes by the primary commercial forum. The skill also requires Claude to note its pick in the output.